**Checklist updates in the internal-investigation skill**

The internal-investigation skill in Anthropic's claude-for-legal employment-legal plugin keeps a `sources-checklist.yaml` file listing the interviews and records an investigation should cover. When newly added data corresponds to an item on it, the skill tells Claude to ask the attorney whether that item should be marked complete or in-progress. Its instruction is explicit: "Do not auto-mark complete — the attorney decides when a source is adequately covered."